Developers have asked Hannah, who administers Claude for her company, to let them continue desk coding sessions from their phones. She needs to know whether the organization can offer that, and how to switch it off later.

The feature is Claude Code Remote Control, which connects claude.ai/code and the Claude mobile apps to a session on a developer's machine. On Team and Enterprise plans, an Owner must first enable the Remote Control toggle in Claude Code admin settings at claude.ai/admin-settings/claude-code.

Two organization configurations limit availability. An organization with Zero Data Retention enabled can't enable Remote Control. An organization with the HIPAA configuration applied can enable it once it has the unified HIPAA configuration. Hannah checks whether either case applies before promising anything. To turn Remote Control off, she uses the `disableRemoteControl` setting.